# A letter to the newest operator of our self-hosted Claude Managed Agents cluster

Welcome. Your first job is to run a session on the new Kubernetes install, which uses the new-install names (`earlierNames: false`). With `earlierNames: true`, the names below differ.

Start by forwarding the server's port:

```bash
kubectl -n cma-server port-forward --address 127.0.0.1 svc/cma-server 8400:8400
```

A failure can mean that another program holds the port. Free it and rerun the command before going on, because that program could read the keys you send. In another terminal, configure the `ant` CLI, using `127.0.0.1` and not `localhost`:

```bash
export ANTHROPIC_BASE_URL=http://127.0.0.1:8400
export ANTHROPIC_API_KEY=$(kubectl -n cma-server get secret cma-server-keys -o jsonpath='{.data.CMA_SERVER__API_KEY}' | base64 -d)
```

Follow the quickstart's steps to create an agent, start a session, and ask for a command. Where it says `compose-sandbox`, use `default`, the environment that the charts create. The agent replies with a hostname, and `kubectl -n cma get pods` shows a pod of that name next to the dispatcher's. By default it disappears roughly 5 minutes after the turn ends, so ask the agent to run `hostname` again if you miss it. Ctrl+C exits the chat.

Notice the `http://` in that URL. The server speaks plain HTTP, and application requests carry the server API key, so clients outside the cluster wait until a TLS-terminating load balancer or ingress fronts the `cma-server` Service.

You will then meet two endpoints. `curl -s https://<host>/cma-server/healthz`, run from outside, should return `{"status":"ok"}`. `/cma-server/readyz` is what a load balancer must probe on each pod if it reaches pods directly, skipping any that returns `503`. The Service already routes only to ready servers.